`BatchCreateParams.Request.Builder.params(...)` sets the message parameters for one request in a Claude Message Batches API batch, using the Anthropic Java SDK. Its argument must be a `BatchCreateParams.Request.Params`; a `MessageCreateParams` is not accepted. The `Request.Params` builder has the same methods: `.model()`, `.maxTokens()`, `.addUserMessage()` and `.addTool()`.

```java
BatchCreateParams.Request.builder()
    .customId("ticket-7")
    .params(BatchCreateParams.Request.Params.builder()
        .model("claude-opus-5-6")
        .maxTokens(16000L)
        .addUserMessage("Classify this support ticket")
        .build())
    .build();
```